A failed attempt to list an organization's spend limits with the beta Claude API endpoint `GET /v1/organizations/spend_limits` may be one of the general HTTP errors that apply to any method. It may also be an HTTP 400 response with an error code listed for this endpoint. To identify that case, read `error.details.error_code` in the response body, where the value is `organization_type_not_supported`.